Restricting Compliance API activity results to a span of dates takes a lower bound, an upper bound, or both, and a type filter can ride along in the same Activity Feed request. With `curl -G`, adding `--data-urlencode "created_at.gte=2026-04-01T00:00:00Z"` next to `--data-urlencode "activity_types[]=claude_file_uploaded"` keeps only uploads at or after that timestamp. Lower bounds are `created_at.gte` and `created_at.gt`; upper bounds are `created_at.lte` and `created_at.lt`.